An HR software company's tool skips empty fields when it builds requests. That works for adding Claude to a new Slack channel, but the developer wonders whether edits can also go out with no configuration block.

In the Claude Tag API, a beta for Claude Enterprise organizations only, settings travel in a `settings` object (`Settings` in C# and Go). Set Up Slack Channel accepts the object without requiring it. Update Slack Channel and Update Slack Workspace both require it, so the tool must include it in every edit:

```json
{"settings": {"enabled": true}}
```

One builder function can serve all three operations, because the same rules for changes apply: a setting left out is unchanged, `null` clears it (the reply mode and a restricted pool have their own rules), and any refused value means that no setting is stored.